At a veterinary clinic, an agent built on Claude Managed Agents tidies appointment exports and waits for a receptionist's go-ahead before certain steps. The developer wiring up the "go ahead" button is used to tool IDs that begin with `toolu_` and is about to send one back.

That would be the wrong value. A call held under the `always_ask` permission policy, or paused by the server under `auto`, is released by a `user.tool_confirmation` event. Its `tool_use_id` field takes the ID of the event that announced the call, and event IDs start with `sevt_`:

```json
{ "type": "user.tool_confirmation", "tool_use_id": "sevt_abc123", "result": "allow" }
```

The button therefore stores the event ID of the waiting `agent.tool_use` event. It should appear only when that event's `evaluated_permission` is `"ask"`, since a confirmation for any other event is rejected with a 400.